**Set a cost-code tag this morning; the report doesn't show it**

*Shouldn't the tag cover all of the project's usage right away?*

Two things are at work in the Usage and Cost Analytics API's beta reports by project tag (header `analytics-usage-cost-2026-08-24`). After a recent change to a project tag, a report can still show the previous value or no value, so check it again later.

Separately, a row that has a project ID and no tag value holds usage in a project that had no value for the tag when the usage occurred. The project's usage from before this morning fits that description if the tag was unset then. An upgraded project whose tags weren't copied is another example of how such a row appears.